**`plugin-dev` for Claude Code**

`plugin-dev` is an Anthropic plugin installed from the `claude-plugins-official` marketplace. It adds skills and agents to Claude Code for writing plugin components, such as skills, hooks, and MCP servers, and for validating the finished plugin. After installation, run this command followed by a description of the plugin you want:

```text
/plugin-dev:create-plugin
```

Claude then walks you through designing, creating, and validating the plugin, which is useful for larger plugins.